So that the lawyer chooses what happens after a portfolio rollup, the output is meant to finish with a decision tree of next steps. Draft the X, escalate, get more facts, watch and wait, and something else are the default branches, and Claude is told to adapt them to what the rollup showed. A sentence or two of advice on where to look first belongs only when an item truly stands out. These instructions come from `/portfolio-status` in the litigation-legal plugin of Anthropic's claude-for-legal repository.